**Q: How does the Claude Security GitHub job authenticate to Azure when it uses Foundry?**

It signs in through a Microsoft Entra application created for that job alone. If you build it with the CLI, create its service principal too, with `az ad sp create`. Then add one federated credential for each full OIDC subject, using issuer `https://token.actions.githubusercontent.com` and audience `api://AzureADTokenExchange`. The full subjects are `<subject>:pull_request`, and `<subject>:ref:refs/heads/<branch>` for each branch of a scheduled or manual scan. With GitHub's default subject template, `<subject>` is `repo:<owner>@<owner-id>/<repo>@<repo-id>`, or `repo:<owner>/<repo>` for an older repository without immutable subject claims. Save the application's IDs as the variables `AZURE_CLIENT_ID` and `AZURE_TENANT_ID`, which the Claude Security workflow's `azure/login@v2` step reads.